**New here: our key service is unreachable. Is there something to reset in the Claude Console?**

I inherited a workspace with our own encryption key and requests are failing.

**Answer:** The repair belongs at the key management service: restore access to it. Your Claude Platform workspace uses a customer-managed key (CMEK), so Anthropic encrypts your data with a key that lives in your AWS KMS, Google Cloud KMS, or Azure Key Vault.

Requests can succeed for up to an hour into the outage and then fail. Once the key stops working, Anthropic can't decrypt what it protects until the service is reachable again. Stored data is unchanged, but records Anthropic can't encrypt during the outage aren't kept. CMEK access comes through Enterprise Frontier Safeguards (beta) or Enterprise Data Controls.